**Async tools: outside text in `user` messages**

Async tools on the Claude Messages API leave a call marked `status: "running"` until its result is sent. During that time, outside text can reach Claude in a `user` message, such as a message that the application relays or a log that a user pastes. Claude, for example `claude-opus-5-6`, sometimes treats such text as the running call's result, even when the application sends results only in `tool_result` blocks. Claude's reading of that text shouldn't be relied on to hold a risky step back.